**One switch, several organizations**

Tomás is the Primary Owner for a media group that has several Claude organizations under one parent organization: one holds the Claude Desktop deployment, and others serve the newsroom and the ad sales team. He wants a history of configuration saves for the desktop deployment only, and assumes he can enable it there without touching the rest.

The history he wants comes from the Compliance API's Activity Feed, an audit record of events such as sign-ins, role changes, and Claude Desktop configuration saves. Its reach is wider than he expects. Turning on the **Compliance API** switch under **Organization settings > API** starts Compliance API recording in every organization under the same parent organization, including the newsroom and ad sales organizations. Before turning it on, Tomás should check what the Compliance API captures in those other organizations.